**Tagging and restricting a key you already have for Claude CMEK**

When a suitable key is already in your Azure Key Vault, the CMEK (customer-managed encryption key) setup for Claude swaps one step. You still create Anthropic's service principal and still give it a role on the key, but you update the key instead of creating one. A single Azure CLI call limits the operations to wrapping and unwrapping and applies the tag containing your lowercase Anthropic organization ID. That call is `az keyvault key set-attributes`:

```bash
az keyvault key set-attributes \
  --vault-name <your-vault-name> \
  --name <your-key-name> \
  --ops wrapKey unwrapKey \
  --tags anthropic-org-<ORGANIZATION_UUID>=true
```